**Q: My Claude Messages API code sends `mcp-client-2025-04-04` and sets `tool_configuration` inside each MCP server entry. Is that still the way to do it?**

That version of the MCP connector (beta, for remote Model Context Protocol servers) is deprecated. Migrating takes two changes. Switch the beta header to `mcp-client-2025-11-20`, and move tool configuration out of the server definition into the `tools` array as MCPToolset objects, which have type `mcp_toolset`. An old `allowed_tools: ["tool1", "tool2"]` for the server named `example-mcp` becomes:

```json
{
  "tools": [
    {
      "type": "mcp_toolset",
      "mcp_server_name": "example-mcp",
      "default_config": { "enabled": false },
      "configs": {
        "tool1": { "enabled": true },
        "tool2": { "enabled": true }
      }
    }
  ]
}
```

The server stays in `mcp_servers`, minus `tool_configuration`. The new pattern handles allowlists, denylists and settings for individual tools.